More control over a self-hosted Claude Managed Agents (beta) worker comes with more responsibility. Without the CLI or SDK worker, your code acknowledges the work items, keeps heartbeats flowing and fetches the agent's skills. It checks the session's permission policy and runs no tool call the policy disallows. Each result goes back as an event of type `user.tool_result` or `user.custom_tool_result`, and the item is stopped once work ends. That list is not exhaustive. The interface for building such a worker is the set of Environments Work endpoints.